**Before testing an MCP server: install or update the app**

Trying out a newly written Model Context Protocol (MCP) server means connecting it to a host application. Servers can connect to any client, and a simple choice is Claude for Desktop. The first step is having a current copy: new users download it from https://claude.ai/download, and people with an existing installation make sure it is on the latest version. Configuring the server in Claude for Desktop comes after that.